**Is there any case where Anthropic still uses new conversations after I've opted out of training on Claude?**

Yes, when its safety classifiers flag them. With the model training setting, "Help Improve Claude", turned off on a consumer plan such as Claude Free, Pro or Max, Anthropic doesn't use new chats or coding sessions for future model training. Flagged conversations are the exception, and they may still be used for four purposes:

- improving Anthropic's internal trust and safety models
- detecting harmful content
- enforcing Anthropic's policies
- advancing Anthropic's safety research

Switching the toggle off therefore doesn't prevent those uses of a flagged conversation.